**A plugin with just one job**

An open-source maintainer, Gareth, wants to share a single set of review instructions with contributors as a Claude Code plugin. Nesting one file under extra folders seemed excessive, so he placed `SKILL.md` directly at the plugin's root, as `my-plugin/SKILL.md`. Now he needs to control what contributors type.

A plugin-root `SKILL.md` has no skill directory to take a name from. The frontmatter `name` field therefore supplies the whole final segment of the command, the part after the plugin prefix and colon:

```yaml
---
name: review
description: Reviews a contribution against project guidelines
---
```

With this header, contributors invoke the skill as `/my-plugin:review`. If Gareth left out `name`, Claude Code would fall back to the plugin's directory name, `my-plugin`, which says nothing about reviewing. He keeps the field for that reason.